"How long can we leave this alone?" asks the owner of a bike-rental booking assistant whose only developer is going on extended leave. The assistant calls Claude Sonnet 4.6, so the answer comes from that model's lifecycle details on Claude Platform.

Claude Sonnet 4.6 came out on February 17, 2026. Its status reads "Active (legacy)": it still serves requests, but it is no longer the current Sonnet model. Anthropic's retirement commitment is that the model will be retired no sooner than February 17, 2027, one year after release. That date marks the earliest possible retirement, so a leave ending before it falls inside the committed period. Anything later is beyond what the commitment covers, and the owner should plan time to consider migrating to Claude Sonnet 5.6, the current Sonnet model.